`api_error_status` is an optional field on the success arm (`subtype: "success"`) of `SDKResultMessage` in the TypeScript Agent SDK, typed `number | null`. It holds the HTTP status code of the API error that terminated the conversation. When the turn ended without an API error, the field is either absent or `null`, so a check has to allow for both cases.

```typescript
import { query } from "@anthropic-ai/claude-agent-sdk";

for await (const message of query({ prompt: "Hello" })) {
  if (message.type === "result" && message.subtype === "success" && message.api_error_status != null) {
    console.error(message.api_error_status);
  }
}
```